**Q: Last I checked, I thought the Claude API was text in, text out. My app has photos of whiteboards and some PDF manuals. Do I have to turn them all into text first?**

No. The Claude API accepts both images and PDFs as input, and each kind of input has limits to check before you build.

For the whiteboard photos, use the Vision documentation at `https://platform.claude.com/docs/en/build-with-claude/vision.md`. It covers supported image formats, size limits, and resolution and token cost, with code examples. For the manuals, use the PDF Support documentation at `https://platform.claude.com/docs/en/build-with-claude/pdf-support.md`, which covers PDF handling capabilities, limits and examples. The two are documented separately, so look up the PDF limits on their own page instead of inferring them from the image rules.